**Which Gem MCP Tools Match the Job? A Guide by Object**

The Gem MCP is the connection that brings Gem recruiting data into Claude. Its Claude marketplace listing presents the tools as one alphabetical list, but each name points to a kind of Gem object. Starting from the object is the quickest way to find the relevant tools.

**If the work concerns a recruiting record,** look at six tools. An application matches `get_application`, a job matches `get_job`, an opening matches `get_opening`, and tasks match `get_tasks`. A person has two tools, `get_person` and `add_note_to_person`.

**When a project is involved,** four names apply: `get_project`, `save_project`, `archive_project` and `edit_project_enrollment`.

**For a sequence,** the choice is among six. Two are get tools, `get_sequence` and `get_sequence_tokens`. Two are edit tools, `edit_sequence_enrollment` and `edit_sequence_stages`. The remaining pair is `save_sequence` and `archive_sequence`.

**Where the need is analytics or reporting,** eight tools are available. Metrics are covered by `get_metrics_catalog` and `query_metrics`, and a saved report by `get_saved_report`. Dashboards use `get_dashboard` and `save_dashboard`, while widgets use `get_widget`, `save_widget` and `delete_widget`.

The verb in a name narrows the choice further. Only dashboards, projects, sequences and widgets have a `save_` tool. Archiving is listed for projects and sequences, deletion for widgets, and adding a note for people. Applications, jobs, openings, tasks and saved reports each appear under a single `get_` tool.